# A conversation about what `fallbacks` buys and what it costs

Two engineers were planning a feature on Claude Fable 5.2 (`claude-fable-5-2`) through the Claude API's TypeScript SDK.

"Suppose the model declines a prompt on policy grounds," the newer one said. "Does the API try another model for us?"

"Only when we ask. The beta `fallbacks` parameter is opt-in. Leave it out and a refused request stops right there. Put it in and the API repeats the same request on the fallback model, inside the call we already made. The advice for `claude-fable-5-2` code is to include it by default."

"And the bill?"

"If the decline comes mid-stream, that part is charged at normal rates. The rescue is charged at whatever the fallback model costs, and cache repricing is handled automatically."

"Will I see where the handover happened?"

"`response.content` gets a block with `type: "fallback"` for every model that ran and declined during the turn. It looks like this in use:"

```typescript
for (const block of response.content) {
  if (block.type === "fallback") {
    console.log(`${block.from.model} declined; ${block.to.model} continued`);
  }
}
```

"So `from` declined and `to` took over. No block means no fallback?"

"Not reliably. A sticky turn can be served by the fallback model and still carry no such block."

"Our nightly job goes through the Batches API."

"Then keep the parameter out of it, because Batches rejects it. It's also unavailable on Amazon Bedrock, Vertex AI and Microsoft Foundry, and the docs don't list it for Claude Platform on AWS. On those cloud platforms we would register `betaRefusalFallbackMiddleware` on the client, which does the job client-side."